A calendar app turns sentences like "lunch with Priya next Tuesday" into a JSON event using the Claude API. Now and then the import step chokes on a reply even though the date and title in it are right, and the developer's test only compares dates.

Format adherence, meaning whether the output follows the required structure, covers this gap. It is one of the side-channel metrics that an eval runner for a Claude app can log on each case in addition to output quality, and it applies when the app's output is structured. JSON events qualify, while the app's free-form daily summary has no such format to track. In an eval built with `/claude-api build-eval`, picking format adherence from the offered menu places it in `perf_fields` in `_state.json` and displays it as a column in the report's full viewer.